It's 1:30, and Aisha has a call with Initech at two. She inherited the customer from a colleague, so she lacks the background. Some of it lives in Salesforce, and the rest is scattered through weeks of Slack messages.

A pre-call brief from Claude Tag covers both places. Aisha posts in the account channel:

```text
@Claude brief me on Initech before my 2pm: account history, recent activity, and anything discussed in this channel lately.
```

Claude pulls from the connected CRM and from the channel discussion, and the brief pairs what is in the system with what the team discussed in that Slack channel. Progress updates and the finished brief both appear in the thread under her message. For this to work, the channel needs a Go-to-market connection such as Salesforce, HubSpot or Gong.